Every morning a scheduled task compiles stock levels for a warehouse manager. When he asks Claude in a chat what Tuesday's run said, Claude comes up empty.

He uses Claude Desktop on third-party (3P), where Claude reads other sessions on the device through a search or a list of tasks. The search skips runs of scheduled tasks, and the list of tasks finds them, but Claude can use that list only in a task. Asking from a task solves his problem. With Unified Claude, conversations that start from the home screen are usually tasks.

The list finds ordinary tasks too, and it doesn't keep projects apart, so tasks from different projects can appear. It doesn't find chats or archived sessions, which only the search covers.